The "return more per call" lever shortens a heavy Claude API agent task by making each tool call deliver more data. A tool can serve bigger pages, or it can accept several IDs in one call instead of one. Either design lets the task finish in fewer calls. The lever has a counterweight: larger results add input tokens and make the context grow, so the saving in calls has to be balanced against both.